**We got a cache hit on a big Claude Haiku 5.5 request and still paid the expensive rate. Billing bug? And will it spread to the rest of the session?**

It isn't a bug if the prompt was over 100,000 tokens. Claude Haiku 5.5 is priced by prompt length, and a request above that threshold pays the higher prices even when part of its prompt was served from the prompt cache. Cached tokens are still input tokens, so they count toward the length.

Nothing spreads backward. Every request is priced separately, which means the earlier calls in your session keep the prices they were billed at. Each later call is judged on its own prompt length too: it pays the higher prices only if its own prompt is over 100,000 tokens.